Marketing leads, sales opportunities, orders, renewals and reporting are the kinds of business work that one Claude marketplace plugin names as areas where users can build workflows and automate them, with further areas covered by the phrase "and more". That plugin is Tray.ai, which connects Claude to the user's applications.